**Q: I just want code. Why would the `build-mcp-server` skill make Claude ask me questions before scaffolding anything?**

The skill, from Anthropic's mcp-server-dev plugin, tells Claude that its first job is "discovery, not code". Its reasoning is that Model Context Protocol (MCP) servers come in many forms, and picking the wrong shape early causes painful rewrites later. Claude is therefore instructed to hold off on scaffolding until the skill's Phase 1 questions about your use case have answers.

Two rules keep this short. Claude is to ask the questions conversationally and batch them into one message instead of going one at a time. And if your opening message already answers them, Claude is to acknowledge that and skip straight to a recommendation.